**Q: Our team writes PHP. I set `MAX_CONCURRENT` in the PHP port of the Claude orchestration mode example, and the subagents still go one by one. What did I break?**

Nothing. The PHP port runs its subagents sequentially and ignores `MAX_CONCURRENT`.

The example, a Claude API agent that splits a task into subtasks through a `Workflow` tool, has two independent limits. `MAX_TOTAL_SUBTASKS` is the largest number of prompts that one fan-out accepts, so it bounds how much the model may queue in a single `Workflow` call. `MAX_CONCURRENT` is the largest number of subagents in flight at the same moment, and the Python version sets it like this:

```python
MAX_CONCURRENT = 10
```

Keeping them separate lets the model plan a large backlog without launching all of it together.